**Does enroll_in_sequence in the Common Room plugin only do sales sequences?**

No. The contact-actions skill uses enroll_in_sequence for three further destinations, and each behaves differently. A HubSpot workflow runs its own automation, such as property updates, tasks and emails, and Claude is told to describe it that way rather than as an email send. A Salesloft AI email task is a RoomieAI email that the owner reviews and sends from Salesloft, so the action itself sends nothing and the rep does the sending. A Salesforce campaign enrollment can start the customer's own automation.